# How to give a deployment's sessions an image and a document at startup

This guide covers `POST /v1/deployments` in the Claude API's beta Managed Agents. The goal is for every session created from a deployment to begin with a screenshot and a style guide in hand.

1. **Add a `user.message` event to `initial_events`.** Each session is sent the events in this array right after creation. The array needs at least 1 event and allows up to 50.
2. **Fill `content` with blocks.** A user message carries an array of `text`, `image`, `document` or `redacted` blocks. The `redacted` type is a placeholder that stands for content withheld by Anthropic model policy.
3. **Pick a `source` for the image.** Use `url` to have the image fetched, `file` with the `file_id` of an earlier upload, or `base64` with `data` and a `media_type` such as "image/png", "image/jpeg", "image/gif" or "image/webp".
4. **Pick a `source` for the document.** Documents accept `base64` (for example with `media_type` "application/pdf"), `url`, `file`, and also `text`, whose `media_type` must be "text/plain".
5. **Describe the document if it helps.** The optional `title` names it, and the optional `context` tells the model more about it.

The resulting `initial_events` value in JSON:

```json
[
  {
    "type": "user.message",
    "content": [
      {"type": "text", "text": "Check the page against the style guide."},
      {"type": "image", "source": {"type": "url", "url": "https://example.com/home.png"}},
      {
        "type": "document",
        "title": "Style guide",
        "context": "Rules for buttons and headings",
        "source": {"type": "text", "media_type": "text/plain", "data": "Headings use sentence case."}
      }
    ]
  }
]
```